Inside a spreadsheet add-in built on the Claude API, most replies open with a tool call that reads cells instead of with a sentence. The developer wants to know when the add-in first has something to act on, and hopes that changing how thinking is displayed will bring that moment forward.

The measure is time to first visible output. It ends at the first output a person or the application can use, which is either the first text or the start of a tool call, so the cell-reading call counts. When the model thinks first, that output arrives only after the thinking is done, whatever the display setting. A display setting is also not a free change: it can delay the first text. She should stamp the time at whichever of the two arrives first and measure any display change before keeping it.